"I decide myself" is an accepted answer when Claude asks who approves matters that need senior sign-off, and so is a person's name or a role like the general counsel, the user's boss or the deal partner. The matters in question are decisions beyond the user's authority, risks calling for a second opinion, and terms that exceed the team's playbook of positions, such as an indemnity structure outside its fallbacks or a higher cap on liability. Claude poses this approval-levels question during the cold-start interview of the commercial-legal plugin, published in Anthropic's claude-for-legal repository.